At ten to six, a freelance web developer still has a long refactoring job to get through, and his train leaves soon. He doesn't want to carry an open laptop across the station just so that a coding task can finish.

Claude Code cloud sessions solve this problem. A cloud session runs on Anthropic-managed cloud infrastructure, not on his own machine, and it keeps working when the laptop is closed. He can therefore hand off the task and step away instead of leaving his computer open until the work is done. To do so from the command line, he runs:

```
claude --cloud
```

After handing over the refactoring task, he can shut the lid and leave while the session continues on Anthropic's infrastructure.